So that follow-up questions can draw on pages found earlier, the developer of a home renovation assistant writes a summary of each page and pastes it into the next prompt.

The web search tool in the Claude Messages API already carries results forward. Every `web_search_result` has an `encrypted_content` string, and when the assistant's blocks are sent back unchanged, the API decrypts it to restore those results in Claude's context. If the string is missing or altered, the request fails with a 400 validation error.

```json
{
  "type": "web_search_result",
  "url": "https://example.com/tile-guide",
  "title": "Choosing floor tile",
  "encrypted_content": "EqgfCioIARgB...",
  "page_age": "April 30, 2025"
}
```

The string is shortened here. The three readable fields describe the source page: `url` is its address, `title` is its title, and `page_age` says when the site was last updated.